`kb-duplicate-charges` is a knowledge base article in the customer-support breakout of Anthropic's agent-sdk-workshop repository, and it explicitly covers the situation in ticket T-1050. It reads: "For past-due accounts specifically: the two charges are almost always the catch-up + current. Look at the dates before assuming it's a dupe." The support agent finds this article because its starting system prompt contains the instruction "Search the knowledge base."